When a newly installed self-hosted Claude Managed Agents server blocks a save or create request, the cause can be a feature that is still off. A session with a `github_repository` resource can't be created before Git repositories are set up. An `environment_variable` credential waits on the setting for environment variable credentials. An agent that names an MCP server can't be saved until the server setting for MCP servers is in place.